**Giving a Slack channel its tools from a script**

An engineering channel in Slack needs Claude to reach the team's GitHub repositories and use its service credentials, and the platform team wants a script to arrange that. With the Claude Tag API, a beta for Claude Enterprise organizations, tool access is packaged under a name and attached to the channel or to its whole workspace. That package is a Claude Tag Bundle. Not every edit to one goes through, since the API can refuse a change under the Bundle rules and limits.